Tomás teaches at a language school whose staff share a Claude Team plan. He has read that chat and Cowork can now be used together, but his account looks unchanged, so he asks the school's director what is wrong.

Nothing is broken. The feature is unified Claude, which Anthropic announced as a public beta on October 8, 2026, and it is off by default. It stays off until an Owner or Primary Owner of the organization enables it.

The director, who is the Primary Owner, can do it this way:

1. Open Organization settings > Capabilities.
2. Turn on "Chat and Cowork unified (beta)".

That setting applies to the whole organization, so it covers the other teachers as well as Tomás. At announcement, the beta wasn't yet available to organizations using HIPAA, customer-managed encryption keys (CMEK) or zero data retention (ZDR).